On his first week at a game studio, Kwame has a sticky note listing the internal repos, asset buckets, and domains that Claude Code keeps getting blocked from reaching while it runs without routine prompts. He wants to know where that list belongs and whether he has to write it all by hand.

The list belongs in `autoMode.environment`. In Claude Code's auto mode, a classifier reviews tool calls, and `autoMode.environment` defines the trusted infrastructure: the repos, buckets, and domains that the classifier counts as trusted. The classifier uses it to decide what "external" means, so any unlisted destination is a potential exfiltration target. To get entries generated for him, Kwame uses this command in Claude Code:

```
/auto-mode-setup
```

For his own trusted infrastructure, the `autoMode` block goes in `~/.claude/settings.json`.